A `memory_store` on Amazon Bedrock is a named container for agent memories in Claude Managed Agents, whose API is in beta. An example is a store named "User Preferences" with the description "Per-user preferences and project context." A store is attached to a session via `resources[]`, and its ID has the form `memstore_...`.